**SEP-1036 recommendations for both clients and servers**

SEP-1036, the Model Context Protocol (MCP) proposal on URL mode elicitation (created 2025-07-22, Final), gives three recommendations that apply to clients and servers alike when a user is sent to a URL for an out-of-band interaction. Both parties should log security events for audit purposes, implement timeout mechanisms for elicitation requests, and provide clear error messages for security failures. These are worded as "should", unlike the separate "must" lists for each party. The current MCP specification is authoritative.